# Decision Guide: How Much Weight Each Valuation Method Gets

An equity research analyst who has valued a company three ways must decide how far to lean on each result. The initiating-coverage skill, in the equity-research plugin of Anthropic's anthropics/financial-services repository, covers the choice in its valuation-methodologies reference.

**Know what each method measures.** Discounted cash flow (DCF) analysis yields intrinsic value grounded in fundamentals. Trading comps, which use the multiples of similar public companies, show current market valuation. Precedent transactions, which use prices paid in past acquisitions, indicate M&A value and the control premium. The reference holds that the three together give a robust framework for determining fair value.

**Start from the typical bands.**
- DCF: 40-60%. It captures fundamental value, but it assumes the projections are accurate.
- Trading comps: 25-40%. They reflect current market sentiment.
- Precedent transactions: 15-25%. They are less relevant unless M&A is likely.

**Then ask four questions.**

| Question | Effect on the weights |
|---|---|
| How confident are you in the forecasts? | Higher confidence means a higher DCF weight. |
| Is this a bull or a bear market? | Market conditions affect how reliable the comps are. |
| Is the company in play, or is its industry consolidating? | If so, precedent transactions weigh more. |
| Is the company mature or growing? | Mature companies get more weight on comps; growth companies get more on DCF. |

A growth company with well-supported forecasts therefore has two grounds for a heavier DCF weight, while a mature company in a consolidating industry has grounds for more weight on both comps and precedents.

The key, according to the reference, is to understand the assumptions driving each method and to present a well-reasoned range that considers multiple scenarios and methodologies.